A failed connection and a 5xx response are different problems, yet the exceptions that the Anthropic Python SDK raises for them share one base class, as do those for 4xx responses. That class is `anthropic.APIError`. Code that wants more detail about what went wrong should look to two of its subclasses, `APIStatusError` and `APIConnectionError`, which hold extra information on the failure.

```python
import anthropic

client = anthropic.Anthropic()

try:
    client.messages.create(
        max_tokens=1024,
        messages=[{"role": "user", "content": "Hello, Claude"}],
        model="claude-opus-5-6",
    )
except anthropic.APIError as error:
    print(error)
```